**I give Claude both the code execution tool and my own Bash tool. They run on the same machine, right? A file written with one should be visible to the other.**

No, they are separate computers. On the Claude API, the code execution tool runs in Anthropic's sandboxed container, while a client-provided tool that runs code, such as the Bash tool or a custom REPL, runs in an environment that you control. Offering both puts Claude in a multicomputer environment.

Variables, files and state do not carry over from one environment to the other, so a file created in the sandbox won't appear in your shell. Claude can sometimes pick the wrong tool or behave as though the two share state. System prompt instructions that spell out the difference help avoid this.